# Design note: where each control sits in the unified Claude experience

In a Claude Team organization with Chat and Cowork unified on, a chat can touch a cloud environment, the internet, connected apps, and a member's computer. Each has its own control.

**The cloud environment.** Anthropic manages a separate, isolated virtual machine for every chat that needs to run code or work with files. A few idle minutes cause the machine to stop, with its disk saved as an encrypted snapshot. Expiry comes 30 days after the environment was created.

**Outbound network traffic.** Allow network egress, under Organization settings > Capabilities > Code execution, determines which internet destinations code in that environment can reach. It has four levels: off, package managers only, a custom list of domains, or all domains.

**Connected apps.** Connector policies (Blocked and Always ask) are configured in Organization settings > Connectors. Anthropic enforces them outside the cloud environment, on every connector call. File movement has two further switches in the same place, both in beta and both off by default: File uploads to connectors governs sending files to connected apps, and File downloads from connectors governs saving files from them.

**The member's computer.** Computer use (beta), in Organization settings > Capabilities, lets Claude use a user's computer through Claude Desktop. It starts off, and it is reaching organizations gradually. Managed computers have another layer, the device policy for Claude Desktop, which is set in the organization's device management (MDM) tool. That policy can turn off computer use and disable local MCP servers and desktop extensions.

**Telemetry.** If the organization has set up OpenTelemetry export in Organization settings > Data and privacy, a chat's cloud session sends the same events that other cloud sessions send.